Lucia manages laptops for a consultancy. Company accounts have server-supplied instructions switched off, but she notices a contractor using them on a company machine after signing in with his own subscription.

These are MCP skills in Claude Code, served by Model Context Protocol servers. On managed devices, developers can sign in with a personal plan, an API key, or a long-lived token, and the organization's defaults don't apply to those sign-ins. Lucia turns skills off at the device level by setting two keys to `true` in a managed settings file or MDM policy:

* `disableDirectMcpSkills` turns off skills from servers other than connectors.
* `disableClaudeAiConnectors` turns off the connectors that Claude Code fetches, including their tools as well as their skills.

With skills turned off, normal resource reads from MCP servers are still allowed.